`phone:read:list_account_settings:admin` and `phone:read:list_account_settings:master` are the two granular OAuth scopes listed for the endpoint List an account's Zoom Phone settings. The pairing comes from the granular-scopes reference in the Zoom plugin, which sits in Anthropic's knowledge-work-plugins repository. The endpoint appears in the Accounts table under Zoom Phone, where no version of the scope without a suffix is given.